**Q: My coding agent on Claude Opus 5.6 gets cut off on long turns, even though the visible output is well under my `max_tokens`. What's eating the budget?**

Thinking is the likely cause. On Claude Opus 5.6, thinking counts toward `max_tokens` even when it isn't returned to you, so a turn can hit the limit while the text you see looks short.

For agentic coding, set `max_tokens` to 128,000 and stream the response. A lower limit can cut off a long turn. The parameter is `maxTokens` in the Java and PHP SDKs and `MaxTokens` in the C# and Go SDKs.